When a stakeholder asks an analyst something like "Why is gross margin down in EMEA this quarter?", the work has four parts: writing SQL, running it on the warehouse, explaining the cause in everyday language, and specifying a dashboard chart so that nobody has to ask again. All four steps can be done in one task by Claude Cowork, which takes the question from the business and returns the query, the explanation and the chart spec.